One use of the Rate Limits API, a part of the Claude Admin API, is removing hardcoded limit values from a gateway or proxy. Anthropic adjusts rate limits, and numbers fixed in code drift away from the real ones when that happens. The gateway instead reads the organization's current limits at two points: once when it starts, and again on a recurring schedule while it runs. The calls need Admin API credentials.